Two tickets reach Samuel's help desk on the same morning. One colleague needs to be logged out, and another has left the company and should be taken off the organization. His Rust support tool needs a distinct action for each ticket.

The Anthropic Rust SDK has both on its beta resource `client.beta().organization().users()`. For the first ticket, `sign_out(UserSignOutParams)` calls `POST /v1/organizations/users/{user_id}/sign_out` and returns a `BetaOrganizationUser`. For the second, `remove(UserRemoveParams)` calls `DELETE /v1/organizations/users/{user_id}` and returns `UserRemoveResponse`. The method behind the DELETE request is named `remove`, not `delete`.

```rust
// sign_out_params: UserSignOutParams
client.beta().organization().users().sign_out(sign_out_params).await;

// remove_params: UserRemoveParams
client.beta().organization().users().remove(remove_params).await;
```